**The context window usage example for Claude Code's status line**

The context window usage example is a status line script for Claude Code that prints the model name, a 10-character progress bar, and the percentage from `context_window.used_percentage`. Filled blocks (▓) number the percentage × 10 / 100, rounded down, and empty blocks (░) make up the rest. This is the part of the Bash version that builds and prints the bar, once `MODEL` holds the model name and `PCT` the whole-number percentage:

```bash
BAR_WIDTH=10
FILLED=$((PCT * BAR_WIDTH / 100))
EMPTY=$((BAR_WIDTH - FILLED))
BAR=""
[ "$FILLED" -gt 0 ] && printf -v FILL "%${FILLED}s" && BAR="${FILL// /▓}"
[ "$EMPTY" -gt 0 ] && printf -v PAD "%${EMPTY}s" && BAR="${BAR}${PAD// /░}"

echo "[$MODEL] $BAR $PCT%"
```